To get the 75th percentile of a column of company metrics in Excel, the formula is `=QUARTILE(range, 3)`, and the 25th percentile is `=QUARTILE(range, 1)`. The middle value comes from `=MEDIAN(range)`, the simple mean from `=AVERAGE(range)`, the extremes from `=MAX(range)` and `=MIN(range)`, and the standard deviation from `=STDEV.P(range)`. All of these are given as statistical functions in the formula reference of the comps-analysis skill, which Anthropic's financial-services repository provides for comparable company analysis.